The sustained-failure window decides the only non-immediate auto-disable trigger for a Claude Managed Agents webhook endpoint. Redirects and non-public addresses disable an endpoint at once, whereas this trigger fires when deliveries have failed continuously for a sustained period. Duration is what matters, and no count of failed deliveries is involved. Any single `2xx` response resets the window, so one flaky event cannot disable the endpoint. When it does fire, `disabled_reason` is `auto-disabled after sustained delivery failures`.